After a dependency bump, a podcast transcript summarizer still works in production, yet a dozen of its Java tests crash during setup with `IllegalStateException`. All of them construct a fake outgoing request by hand to exercise an interceptor, the code that handles a request on its way out.

The Claude API Java SDK version for API version `2026-10-21` requires a base URL on any `HttpRequest` you build yourself. In v2, `build()` accepted the omission and returned a request whose `baseUrl()` was `null`. It now throws. Production traffic is unaffected because the requests that the SDK builds already had a base URL. Add one to each hand-built request:

```java
HttpRequest request = HttpRequest.builder()
    .method(HttpMethod.GET)
    .baseUrl("https://api.anthropic.com")
    .build();
```